**Full list of error reasons for plugin scans?** *Claude Plugins API, writing an enum. What can `reason` be when `content_scan.status` is `errored`?*

There are four values:

- `scan_invalid_archive`: the scan refused or could not process the version's archive.
- `scan_did_not_finish`: the scan did not finish, or its result is no longer available.
- `scan_unavailable`: the scan could not run, or its result is unavailable at the moment.
- `null`: a compliance configuration, such as customer-managed encryption keys or zero data retention, prevented the scan.

Your enum therefore has to allow a null. Spelling also depends on the request: one that sends the `ce-plugins-2026-09-01` beta gets these values with hyphens in place of underscores, such as `scan-did-not-finish`. Match whichever spelling your requests receive.